Pacific Community Ventures (PCV), a nonprofit community lender, has two Claude-powered solutions, both built by its own team. The first is AIKKA, a voice survey tool that supports research centered on workers and business owners. The second is an underwriting co-pilot for PCV's lending work, which was in early development at the time of the Claude case study about PCV.